A nightly export at a wedding planning marketplace saves the setup of every toolset that Claude uses in Slack. The developer wants the file to include the keys for the outside calendar and mapping services, so that everything could be rebuilt from it.

That part of the export can't be written. The toolsets are Claude Tag Bundles, named sets of access that can include credentials for outside services. No endpoint of the Claude Tag API returns a credential's secret, so a key stored in a Bundle can't be read back.

The export can still capture descriptive fields. Listing Bundles returns each one's `id`, `display_name`, `description`, `instructions`, `created_at` and `updated_at`, given an Enterprise Admin API key with the `read:claude_tag` scope. The secrets have to come from the team's own records. The API is in beta and open only to Claude Enterprise organizations.